All alerts at a board-game publisher flow through one log-monitoring tool: servers, laptops, the web shop. The exception is the Claude organization behind its rules-explainer bot, where security decisions change and nobody is notified.

Anthropic provides sample detection rules for an organization's Security posture on Claude Platform, meant for a security information and event management (SIEM) system such as the publisher's tool. They work on activities that the Compliance API Activity Feed records. Two things must be in place first: the Compliance API has to be enabled, and the SIEM has to store those activities, because the rules assume that it does.

The samples cover accepted risks, controls attested as Failed, unexpected editors, bursts of changes and attestations that end automatically. Each is a plain description plus a query in no particular query language, which the publisher's developer translates into the tool's syntax.